**My log-search tool sends back enormous payloads. Surely anything I put in a `tool_result` lands in Claude's context window?**

Not when the call comes from code. Under programmatic tool calling on the Claude API, Claude writes a Python script that invokes your tool inside a code execution container. The result you provide goes to that running script, and intermediate results are not loaded into the context window.

What Claude receives is the final output, once all code execution completes. A script can therefore sift through large log payloads and hand the model only the lines that matter. The feature needs the code execution tool at `code_execution_20260120` or later and a supported model, for example `claude-sonnet-5-6`.